In a multi-turn home-renovation advisor, each new request to Claude includes the earlier conversation. The developer sees short status lines such as "Outlining the provisioning and replication setup step." in `thinking` blocks, takes them for interface decoration, and considers rewriting them before the next turn.

These lines are thinking titles, a beta Messages API feature enabled on streamed requests with `thinking.display` set to `"titles"` and the `thinking-display-titles-2026-12-01` header. A block that holds titles is still an ordinary `thinking` block, the part of a response that represents Claude's reasoning. The usual rules for sending thinking blocks back apply to it.

The advisor should return these blocks to the Claude API unchanged. Any tidying for display, such as trimming the trailing newline, belongs on a separate copy used by the interface.